**Q: Honestly, I used AI on part of a short story and now I feel weird calling it my own. Does anything in Claude Academy deal with that?**

Yes. The Creative Value Lens lesson, part of the AI Fluency for Creative Work course, takes up that worry. One of its stated goals is to help you better answer the authenticity question: "if AI touched it, is it still mine?" The lesson gives you a way to work through it by dividing authenticity into two parts, the decisions in the work itself and what the audience perceives. It also links authenticity most directly to Human Connection, the relationship a work facilitates, which is one of the three kinds of creative value the lens names.